**Which of three workloads can wait?**

An engineering lead at a travel company has three Claude API workloads: a live help chat, an agent whose next lookup depends on what the last one returned, and a weekly review of refund requests.

Only the third fits the Batch API, an asynchronous queue for independent, single-shot requests. It works when no one is waiting and a loop's inputs can be fetched up front. The chat cannot absorb the 24-hour window, and the agent with dependent lookups cannot be flattened into one shot.

Flattening can also change how the model reasons. In the August 2026 Claude Cookbook cost-optimization guide, Sonnet at medium effort ran batched at roughly half the cost of the best interactive configuration but scored 9/10 rather than 10/10. It missed a claim whose fraud record looked clean but carried a note that the score needed recomputing. The lead should run an eval on the flattened version first.